After a travel startup's weather tool asks for a missing detail and receives it, the backend engineer, Lena, has everything needed to answer. Her question is which call the answer belongs to: the first attempt or the second one that carried the detail.

Under the ephemeral workflow of Model Context Protocol SEP-2322 (Multi Round-Trip Requests, Final, created 2026-02-03), meant for tools that accumulate no server-side state, the first request ended when her server returned `input_required`. The final result therefore answers the retry and carries the retry's JSON-RPC id. It sets `resultType` to `"complete"`, which tells the client that the final content is inside, and includes the `content` array and `"isError": false`:

```json
{
  "jsonrpc": "2.0",
  "id": 3,
  "result": {
    "resultType": "complete",
    "content": [
      { "type": "text", "text": "Current weather in New York:\nTemperature: 72°F\nConditions: Partly cloudy" }
    ],
    "isError": false
  }
}
```

Here 3 is the retry's id. The current MCP specification governs wherever it differs from the SEP as finalized.